**Worked example: two requests arrive at `/webhooks/zoom`**

This trace follows the webhook handler from the authentication guide of the Zoom plugin, a partner-built Claude plugin in Anthropic's knowledge-work-plugins repository. The guide, part of the plugin's REST API skill, secures Zoom webhooks by checking the request signature first and handling the event only afterward.

```javascript
app.post('/webhooks/zoom', (req, res) => {
  if (!verifyWebhook(req, process.env.ZOOM_WEBHOOK_SECRET)) {
    return res.status(401).send('Invalid signature');
  }
  
  // Process webhook
  const event = req.body;
  // ...
});
```

Here `verifyWebhook` is the guide's helper that returns true or false for a signature match, and the secret passed to it comes from the `ZOOM_WEBHOOK_SECRET` environment variable.

*First request.* Call its `x-zm-request-timestamp` header value T and call the output of `JSON.stringify(req.body)` B. The helper assembles the string `v0:T:B`, with the real values substituted. It runs HMAC-SHA256 over that string, keyed with the webhook secret, and produces a hex digest, H. The expected signature is `v0=H`. Suppose the request's `x-zm-signature` header holds exactly that value. The comparison succeeds, the `if` branch is skipped, and the handler assigns `req.body` to `event` for processing.

*Second request.* The same computation runs with this request's own timestamp header and body, but suppose its `x-zm-signature` header contains something other than the expected value. A header carrying only the bare digest, without the `v0=` prefix, would be one such mismatch. Because validity requires exact equality, the helper returns false. The handler answers with HTTP status 401 and the text "Invalid signature", and the `return` ends the function before the line that reads the event is reached.